**How to connect a workload to the Claude API with the Connect workload wizard**

Workload Identity Federation (WIF) authenticates a workload to the Claude API using JWTs from your own identity provider. It needs three resources: an issuer (the registered provider), a service account (the non-human identity the workload acts as) and a federation rule (the binding between them). The Claude Console's **Connect workload** wizard creates all three in one guided flow and then checks the connection end to end.

Before starting, confirm three things. You hold the admin role in your Anthropic organization. Your identity provider is OIDC-capable and has a reachable JWKS endpoint serving its public keys, or, for an air-gapped cluster, you have a JWKS document to paste. Your workload can obtain an identity token from that provider.

1. Open the Workload identity page at `platform.claude.com/keys/workload-identity` and select **Connect workload**.
2. Pick the tile for GitHub Actions, AWS, Google Cloud, Microsoft Entra ID or Kubernetes. The tile prefills the issuer URL pattern and the match fields that the provider's JWTs support. Any other standards-compliant provider, SPIFFE or Okta for example, goes through **Custom OIDC**.
3. Complete the guided fields: issuer configuration, match conditions, and names for the service account and rule.
4. If you want an early check, select **Verify issuer**. This optional dry run happens before anything is created and confirms that Anthropic can fetch and parse the JWKS from your URLs, so reachability and configuration mistakes surface early.
5. Let the wizard create the resources, then trigger a token exchange from your workload. The wizard listens for a successful exchange for 15 minutes.

Missing that window loses nothing. The issuer, service account and rule remain in place, and the federation rule's detail page lets you run the test again.